**Code review: a forced weather tool call, Python SDK, moving to Claude Opus 5.6**

The pull request changes only the model ID of a Messages API call that ran on Claude Opus 5:

```python
client.messages.create(
    model="claude-opus-5-6",
    max_tokens=1024,
    tools=tools,
    tool_choice={"type": "tool", "name": "get_weather"},
    messages=[{"role": "user", "content": "What is the weather in Paris?"}],
)
```

**Blocking: this returns a 400.** Forced tool use, meaning the `tool_choice` types `tool` and `any`, isn't supported on Claude Opus 5.6. The message reads `tool_choice: type "tool" and "any" are not supported for this model.` The token counting endpoint rejects these types too, so check any counting call with the same arguments. Code arriving from Claude Opus 4.8, 4.7, 4.6, 4.5, 4.1 or Claude Sonnet 5 hits the same break.

**Suggested rewrite:** use `auto`, turn on strict tool use, and name the tool in the prompt.

```python
client.messages.create(
    model="claude-opus-5-6",
    max_tokens=1024,
    tools=[{**tool, "strict": True} for tool in tools],
    tool_choice={"type": "auto"},
    messages=[
        {
            "role": "user",
            "content": "What is the weather in Paris? Use the get_weather tool.",
        }
    ],
)
```

Structured outputs are the other option alongside strict tool use.

**Follow-ups before merging:**

- Under `auto`, Claude Opus 5.6 might not call the tool. The caller needs a branch for a response that has no `tool_use` block.
- The comprehension above marks every tool strict. Limit `strict: true` to custom tools whose `input_schema` fits the JSON Schema limitations. One such limitation is that every object must set `additionalProperties: false`.
- For tools that are strict, remove nonstandard schema keywords and handle output that fails the schema.